A research lead is handing her team over to a successor, who would like to keep her Claude working history as a reference. The administrator searches the admin portal for a way to freeze those conversations so that nothing gets deleted during the handover.

No such control exists for Claude Desktop on Claude for Government. Administrators cannot place a legal hold on conversations: the admin portal has no hold, and no setting stops users from deleting their own history.

The way to keep a copy is to back up the user's data. Conversation content stays on the user's device, so the administrator copies the folders that hold it with the agency's endpoint management tools. Data from the Claude for Government web app is a separate case from this desktop history.